**How to keep Claude Code on Amazon Bedrock on Opus 5.5 when you need zero data retention**

Follow these steps if your organization needs zero data retention. Steps 1 and 2 are both required.

1. **Get a confirmation.** Contact your AWS or Anthropic account team and remain on Claude Opus 5.5 until they confirm your account. In the same request, have them confirm that zero data retention is in effect for Opus 5.5 and for every other model your Claude Code sessions use.

2. **Pin Opus 5.5 for your users.** A pin ties a model alias such as `opus` to one exact Amazon Bedrock model ID. Set `ANTHROPIC_DEFAULT_OPUS_MODEL` in managed settings:

```json
{
  "env": {
    "ANTHROPIC_DEFAULT_OPUS_MODEL": "us.anthropic.claude-opus-5-5"
  }
}
```

   On Mantle, leave off the `us.` prefix.

3. **Know how the pin's location affects update prompts.** When Claude Code starts, it checks that the account can use the models it plans to run. If a user pinned an older version and the account can invoke the newer one under the same prefix as the pin, such as `eu.`, Claude Code offers to update the pin. Accepting writes the new model ID to the user settings file and restarts Claude Code.

   A pin in the `env` block of managed settings is exempt: Claude Code neither checks it nor prompts about it. The same exemption covers a pin that points to an application inference profile ARN, since an administrator manages that profile. From v2.1.354 onward it also covers a pin in the `env` block of project settings, local settings, or settings passed with `--settings`.